**The code to read in the guided demo**

A learner working through the guided demo in Anthropic's `anthropics/agent-sdk-workshop` repository has one Python function to study above the rest, because that function is the lesson. It calls for reading only, since changes belong in `config.py`. The function is named `build_options()`, and it lives in `agent.py`, the file that serves as the demo's entry point and that also stays unedited.